Last month a bicycle parts distributor's Dutch unit returned results every night. This week, each request for it ends in "not found", and the developer cannot tell the cause from the logs.

The request goes to the Security posture endpoint of the Claude Compliance API. A single 404 means only that the organization is not read on that run. An organization that has returned a 200 and then returns a 404 on several runs in a row needs a person, once:

1. Ask someone with access to the Security posture page whether the page was turned off for the organization.
2. If it was not turned off, contact your Anthropic representative.

Several causes are possible. The organization might have been deleted, or your access, Security posture, or the endpoint might have ended for it. Raise one ticket, not one for each night.